While debugging a warehouse stock bot, Mei Ling sees that her loop sometimes runs a tool, sometimes makes another request without running anything, and sometimes simply ends. She is using the tool runner in the Anthropic Python SDK (`client.beta.messages.tool_runner()`), which calls her `@beta_tool` functions automatically. Each message's `stop_reason` decides what the runner does next, so that is the field to log:

```py
for message in runner:
    rich.print(message.stop_reason)
```

On `tool_use`, the runner executes the requested tools and sends the results back. On `pause_turn` or `compaction`, it sends the turn back unchanged so that the server can resume it. Any other stop reason makes that message the final one: the runner yields it and stops, without running tools. If her bot ended with no tool executed for the last message, this third case is the first thing to check.